An IT consultant is writing rules for a client's Claude Desktop rollout and wants a list of the Microsoft 365 actions that the app treats as outgoing communication. He assumes it covers email only.

The local Microsoft 365 connector groups eight tools as send tools, and they span mail, calendar, and Teams:

* Mail: `outlook_send_mail`, `outlook_send_draft`, `outlook_forward_mail`
* Calendar: `outlook_create_event`, `outlook_update_event`
* Teams: `teams_send_chat_message`, `teams_send_channel_message`, `teams_reply_channel_message`

By default, Claude asks the user before each call to a send tool, and the prompt offers no approval that lasts. He needs these exact names for `toolPolicy` in the connector entry: in Claude Desktop 18.57950.1 or later, an `allow` for `"*"` or a wildcard resolves to `ask` for them. `outlook_delete_event`, `outlook_respond_to_event`, and `outlook_set_vacation` also prompt by default but aren't send tools.